**Q: Sizing a host for self-hosted Managed Agents. I'm assuming the CLI worker fires off a session's tool calls in parallel by default, right?**

The default is the opposite. In Claude Managed Agents (beta), the `ant` CLI worker's `--max-concurrent-calls` flag sets how many tool calls of a session can run at the same time, and it defaults to `1`. Out of the box, a session's calls therefore run one at a time.

Concurrency is opt-in. With a higher value, calls run concurrently under the same rules as in the SDK, and `-1` removes the limit.

```bash
ant beta:worker poll --max-concurrent-calls 5
```

If your poller uses an `--on-work` script, it ignores this flag. Put it on the `ant beta:worker run` command that the script starts.